**How do I delete a plugin's install setting through the API, so it stops having its own override?**

Use the Remove Plugin Installation Setting endpoint of the Claude Plugins API:

```
DELETE /v1/organizations/plugins/{plugin_id}/installation_settings/{target}
```

It removes an organization-owned Plugin's own installation setting, and the `target` decides the scope: either the whole organization or a single RBAC Group. One call clears one target. The endpoint does not work on member-owned Plugins, which return 404, and a target with no setting of its own also returns 404. Authenticate with an Admin API key that has the `write:plugins` scope. The Plugins API is available only to Claude Enterprise organizations, and not to those with HIPAA readiness enabled or to Claude Platform (Claude Console) organizations.